Before a Go project can send requests to Claude through Anthropic's SDK, the SDK has to be added as a dependency. One shell command does it, using Go's own `go get` tool with the SDK's module path:

```bash
go get github.com/anthropics/anthropic-sdk-go/v2
```

The module fetched this way, `github.com/anthropics/anthropic-sdk-go/v2`, is the Anthropic Go SDK for the Claude API.